**`Ctrl+A` in the `claude --resume` session picker**

`Ctrl+A` widens Claude Code's session picker to every project on the machine. It is the step to use when `claude --resume <session-id>` fails with `No conversation found with session ID` and the session you want was interactive. Open the picker without an ID:

```bash
claude --resume
```

Press `Ctrl+A`, then select the session. Sessions created with `claude -p` or the Agent SDK aren't listed in the picker, so this method doesn't find them.